The `stop_reason` on `session.thread_status_idle` describes one thread of a Claude Managed Agents session, and it is a poor detector of budget pauses. Usually a thread paused at the spending cap reports `budget_reached`. If its final model request crosses the cap and also finishes the turn, however, the thread reports `end_turn`. The session-level `stop_reason`, found on `session.status_idle`, still says `budget_reached` in that case. Detection logic should therefore key on the session's value and not on the values of individual threads.